**Moving a Linear issue to "Done"**

Changing a Linear issue to "Done" or "In Progress" through the GraphQL API starts with finding the UUID of that workflow state. The lookup is per team: `team { states { nodes { id name type } } }` returns each state's `id` alongside its `name` and `type`. According to the linear-api skill in the claude-tag-plugins repository, the UUID found there is then set as `stateId`, one of the fields that `issueUpdate` accepts.

```graphql
issueUpdate(id: "...", input: { stateId: "<workflow state UUID>" }) { success }
```